`Nothing started. Claude Code's built-in /ship comes from the Ship plugin`, or the matching text for `/steward`, points to the plugin behind these pull request commands. Your administrator is the person to ask when the organization switched it off. Otherwise, delete any setting named in the message first, `disableBundledSkills` for example. Next, type `/plugin` at the Claude Code prompt in a terminal session (v2.1.359 or later), open the **Built-in** tab, and turn on the plugin called **Ship**.